The Add RBAC Group Member endpoint of the Claude API puts one User into an RBAC Group. It is an HTTP POST request, with the group's ID filling the placeholder in the path:

```
POST /v1/organizations/rbac_groups/{rbac_group_id}/members
```

This endpoint belongs to the RBAC Groups API, so only Claude Enterprise organizations can call it. It does not work for groups provisioned by an identity provider (source type `"scim"`), because the membership of those groups cannot be modified via the API.